An agent that cleans up product listings for a bicycle shop stops mid-job. It announced a tool call, reported no error, and then went quiet. The developer needs to recognise this moment in code.

In Claude Managed Agents, a tool call can be paused until the client application decides on it. This happens under the `always_ask` permission policy, or under the `auto` policy when it reaches no determination. The PHP SDK signals the pause on the tool-use event itself: `$event->evaluatedPermission === 'ask'`. The check covers both `agent.tool_use` and `agent.mcp_tool_use` events:

```php
foreach ($stream as $event) {
    if (in_array($event->type, ['agent.tool_use', 'agent.mcp_tool_use'], true)
        && $event->evaluatedPermission === 'ask') {
        echo "Paused for a decision: {$event->id}\n";
    }
}
```

The `$stream` here was opened with the beta call `$client->beta->sessions->events->streamStream()`. A loop that tests only `agent.tool_use` would miss paused MCP tool calls.